**Finding the right Mantle model IDs behind a gateway**

If Claude Code's requests pass through a gateway on their way to Mantle, an Amazon Bedrock endpoint with its own model lineup, you may see a `400` naming the model ID you sent. Inference profile IDs such as `us.anthropic.claude-sonnet-4-6` don't work on Mantle, so you need to learn which IDs are right for your setup. For a gateway connection, get that answer from the gateway's operator.